**Reviewing a Rust pull request: why does the Bedrock client builder set an `anthropic-version` header, and why are there no AWS keys in the code?**

Both are correct for the Anthropic Rust SDK on Amazon Bedrock's `bedrock-runtime` endpoint. `bedrock::ClientBuilder::from_env()`, from `anthropic::platforms::bedrock`, relies on the default AWS credential providers, such as `~/.aws/credentials` or the `AWS_ACCESS_KEY_ID` and `AWS_SECRET_ACCESS_KEY` environment variables, so no keys appear in the source code.

The header depends on the model. Claude models numbered 4.6 or lower, `global.anthropic.claude-opus-4-6-v1` among them, require `bedrock-2023-05-31`. They don't support API version `2026-10-21` on Bedrock, which is the latest SDK's default, and a request that sends it can return a 400 error.

```rust
use anthropic::platforms::bedrock;

let client = bedrock::ClientBuilder::from_env()
    .region("us-west-2")
    // Required for models numbered 4.6 or lower
    .default_header("anthropic-version", "bedrock-2023-05-31")
    .build()?;
```